Tom gave all Claude Desktop users at his publishing house a colored banner, then changed only the wording for freelancers. The freelancers now see the new text without the color.

This is how the Claude apps gateway merges policies. The `match: {}` catch-all policy acts as a base, and the gateway fills in any keys that a role policy's `desktop` block leaves unset from the base's `desktop` block, as it does for `cli` blocks. A key set in the role policy generally wins, and arrays and nested objects are replaced whole. Setting `banner.text` for freelancers therefore dropped the base's `banner.backgroundColor`. Tom needs to repeat the color inside the role policy's `banner`.

There are exceptions. `disabledBuiltinTools` and `builtinToolPolicy` keep the base's restrictions, and under `policy_mode: layered` the `managedMcpServers` key follows its own merge rule.